# Prompt-only classification with Claude Haiku 5.5

A classifier assigns each input one label from a fixed list. The Claude Cookbook guide "Classification with Claude" (published May 19, 2024) builds one in Python for insurance support tickets, and its first working version relies on a prompt alone, with no example tickets.

The 10 category definitions are written as XML. Every category is a `<category>` element with two children: `<label>` carries the name, and `<content>` describes the tickets that belong there.

```xml
<category>
<label>Claims Disputes</label>
<content> Complaints about denied or underpaid claims Requests for reconsideration of claim decisions Inquiries about appealing a claim outcome
</content>
</category>
```

A Python function named `simple_classify` sends these definitions to Claude together with one ticket, and it illustrates three prompt engineering techniques. The first is a structured XML template. The definitions go inside `<categories>` tags and the ticket goes inside `<ticket>` tags, which makes both easy for Claude to parse, and the prompt closes with "Respond with just the label of the category between category tags." Python's `.replace()` fills the `{{categories}}` and `{{ticket}}` placeholders. The second technique controls the output with tags and a stop sequence, a string at which Claude stops generating. The third is leaving sampling at its default settings.

On 68 test tickets, this classifier reached 74% accuracy with Claude Haiku 5.5, far above the roughly 10% expected from random guessing among 10 categories. Its errors were uneven. General Inquiries had 0.00 recall, meaning that none of those tickets received the correct label, and Billing Inquiries had 0.50 precision and 0.50 recall. Confusion between similar categories suggests that Claude needs more context to make finer distinctions.